**Q: I'm writing my first custom skill for Claude. I dropped my instructions into SKILL.md as plain notes. Is that enough?**

Not quite. A custom skill is a folder with a `SKILL.md` file, and that file has to open with YAML frontmatter, a metadata block between two `---` lines. Two string fields are required there: `name` and `description`. Your notes go below the block, as the markdown instructions Claude follows once the skill loads.

```markdown
---
name: brand-guidelines
description: Apply Acme Corp brand guidelines to presentations and documents, including official colors, fonts, and logo usage.
---

# Brand Guidelines

Apply these standards when creating presentations, documents, or marketing materials for Acme Corp.
```

Leaving out either field isn't an option, and the frontmatter must come first in the file.